`path` lines in the `doctor` output of a Claude Enterprise MCP tunnel client start with `SKIP` even on a passing check. Testing the connection is the job of the `auth` check, which explains the label. The content of a `path` line still counts: the check that the client uses the network's HTTP forward proxy passes only if each of the two `relay.anthropic.com` hostnames has a `path` line naming that proxy, along with an `auth` line starting with `OK`.